Priya runs engineering operations at a logistics company, and leadership has just approved Claude Code for all of its development teams. She has a notebook full of scattered questions: how to get it running, how to keep it under control, and how to bring several hundred developers on board in an orderly way. She wants one starting point that treats the whole job together.

Claude Academy has a page for this, titled "Set up and govern Claude Code." It covers deploying Claude Code across an organization end to end, spanning setup, governance, and rollout. From it Priya can reach a deployment wizard, the enterprise admin guide, an Enterprise billing overview, a communications toolkit, and a list of reference guides. The page lives at https://academy.claude.com/products/code/setup.